Friday's sprint planning at a coffee roasting company includes a ticket to stamp budget codes on claude.ai projects automatically. The developer adds a "blocked by" list, since some items depend on other people in the Claude Enterprise organization.

Tagging projects through the Admin API uses project tags, a beta feature, and four things must be in place:

1. Access to project tags.
2. A tag key, meaning a reporting category such as `cost_code`, created by an organization owner on https://claude.ai/admin-settings/tags.
3. An Enterprise Admin API key from the primary owner, with `read:project_tags` for `GET` and `write:project_tags` for `POST`, plus `read:analytics` if project IDs come from the Analytics API. Scopes can't be added later.
4. The `ce-project-tags-2026-10-09` beta header on every request. The SDK and the `ant` CLI send it, and their latest version is needed.